The engineer who fixed lost reasoning in a library's reference-desk chatbot on Claude Opus 5.5 is moving teams, and her successor needs to know what guards the fix and what remains open.

A preserved-thinking migration report, which covers edits that invalidate earlier `thinking` blocks on the Claude API, ends by saying what was set where for three items:

- Production setting: `"error"` or, as a stopgap, `"drop_block"`, set explicitly with approval. It is never `"error"` while an unfixed cause remains.
- CI replay: one multi-turn capture per traffic class replays with `"error"`, so a new prefix edit fails the build.
- Alert: it fires on the first `prefix_binding_mismatch` entry per conversation, not on the count.

The last part names the next step or approval needed: a measurement budget, an eval prerequisite, or "no changes recommended", which is a successful outcome.